A startup's lawyer learns that the engineering team has trained a large model able to write, summarize and code. She has to decide whether it counts as a broad, all-purpose model under European rules, and whether it falls into the heavier category.

The ai-governance-legal plugin's `/ai-inventory` skill (anthropics/claude-for-legal) defines both terms. GPAI, general-purpose AI under the EU AI Act, is a model trained on broad data at scale, designed for generality, and capable of competently performing a wide range of distinct tasks. GPAI with systemic risk is a model with cumulative compute above 10^25 FLOPs, or one designated by the Commission.

In the inventory record these become the tier values `gpai` and `gpai_systemic`. Both definitions carry the tag `[verify against current AI Act text — Article 51 and surrounding]`, which leaves confirmation to the lawyer.